**Q: How do I stop organizations from changing a setting I've chosen in Claude for Government?**

Lock it. A lock prevents the levels below yours from changing a Config setting. To set one:

1. Open **Settings > Config** in the admin portal, on the tenant Config page or at either group level (tenant-wide group or organization group).
2. Expand the setting.
3. Choose **Must use this value**.
4. Save.

Lower levels then see the setting marked **Locked by** your level and can't change it. Settings that only a tenant administrator can set don't need a lock. At the organization group level, only the **Allowed connectors**, **Approved plugin sources** and **Blocked plugin sources** lists can be locked.